Someone who wants a mockup, a prototype or a set of screens from Claude does not need to go to one particular place. Asking in an ordinary web or desktop app conversation starts a design, and so does picking Design from "Make something new" in the sidebar's Artifacts area and describing the idea there. A developer working in a repository can make the request in Claude Code, which has the added benefit that Claude can read the product's code. All three routes begin a Claude Design design.